For a math tutoring service in Java, a developer has been hand-writing JSON that describes an addition function's arguments, and it keeps drifting from the code. The Anthropic Java SDK's beta tool runner, which runs tools when Claude calls them, generates that JSON schema from the annotated fields of an input class.

```java
@JsonClassDescription("Add two numbers together")
static class CalculateSum {
    @JsonPropertyDescription("First number")
    public double a;

    @JsonPropertyDescription("Second number")
    public double b;
}
```

From this class the SDK produces:

```json
{
  "name": "calculate_sum",
  "description": "Add two numbers together",
  "input_schema": {
    "type": "object",
    "properties": {
      "a": { "description": "First number", "type": "number" },
      "b": { "description": "Second number", "type": "number" }
    },
    "required": ["a", "b"],
    "additionalProperties": false
  },
  "strict": true
}
```

Both `double` fields map to `"type": "number"` and appear under `required`. The schema sets `additionalProperties` to `false`, and the tool itself is marked `"strict": true`, which is strict tool use. The developer edits only the Java class.